**Auto mode: availability at launch**

Auto mode, the Claude Code permissions mode in which Claude makes permission decisions for the user, launched on March 24, 2026 as a research preview on the Team plan. Anthropic said on that date that the Enterprise plan and API users would get it in the coming days. At launch, auto mode worked with two models: Claude Sonnet 4.6 and Opus 4.6.